An answer about a document may reach your code in several pieces rather than as one string. In the Claude Cookbook's Citations notebook, which calls `claude-sonnet-5-5` through the Anthropic Python SDK, a question about Amazon's 2023 revenue produced four text blocks. Two were linking phrases, "According to the letter, " and ".\n\nBreaking this down by segment:\n", and neither had references. The other two stated revenue figures and pointed to the shareholder letter. This splitting is how the Claude API behaves when citations are enabled: only text content blocks with supported claims carry a `citations` array.